**Troubleshooting an Agent Skill that Claude navigates poorly**

An Agent Skill on Claude Platform is a package made of a main `SKILL.md` file, metadata (a `name` and a `description`), and optional bundled files such as references and scripts. Its author should watch how Claude really moves through those files during tasks and revise from that evidence instead of from assumptions. Four symptoms are worth tracking.

*Symptom: the files are opened in an order you did not expect.* The layout may be less intuitive than it seemed when you designed it.

*Symptom: an important file is referenced, but the reference is not followed.* This is a missed connection. The link may need to be more explicit or placed more prominently.

*Symptom: one bundled file is read again and again.* Overreliance on a single file suggests that its content may belong directly in `SKILL.md`.

*Symptom: a bundled file is never opened.* There are two possible causes: the file might be unnecessary, or the main instructions might signal it poorly.

A separate check concerns activation. The `name` and `description` fields are what Claude uses to decide whether to trigger the Skill for the current task, which makes them particularly critical. Confirm that they state both what the Skill does and when it should be used. A description that covers only the first half leaves out information needed for that decision.